**Finding which Code Artifacts exist under a parent organization**

To see the Artifacts that belong to the organizations beneath a parent organization, a caller of Anthropic's Compliance API sends this request:

```
GET /v1/compliance/apps/code/artifacts
```

Ownership sets the scope of the result: it covers Artifacts whose owners are organizations under that parent. This endpoint, found in the API's Code section, is named List Code Artifacts.